**Q: I'm picking a workshop to try this weekend. My impression is that the Deal Desk interface isn't just a box that shows a final answer, and that you can watch and step in while the agents work. Have I got that right?**

Yes. The UI of Deal Desk, a Claude Managed Agents workshop in Anthropic's `cwc-workshops` repository, streams every event from the session. It also gives you three ways to take part. You can confirm gated tool calls, meaning calls that need your approval. You can define outcomes inline, from within the chat. And you can tab into the thread of each research sub-agent that the coordinator agent delegates to.